**Q: After the December 2026 change, what happens to send-email and the other limited tools? Our connector default is No restriction.**

Any of the 11 limited tools that you haven't set individually will land on Needs approval, even with No restriction as the default. This happens when Anthropic removes the limit on or after December 9, 2026, for Team and Enterprise organizations that added Claude's Microsoft 365 connector before November 9, 2026. The 11 tools send email or Teams messages, create, change, delete, or respond to calendar events, or set automatic replies.

Settings you've saved are kept, so a tool you set to Blocked stays Blocked. If the whole connector is Blocked, its tools remain blocked. Organizations that have enabled HIPAA aren't part of the change.